Fast, reliable access to primary legal sources is the need that one Claude marketplace listing says its plugin suits. The audience it describes goes beyond attorneys and legal researchers: journalists, academics and pro se (self-represented) litigants are named as well. The plugin described this way is CourtListener, which Free Law Project builds and operates.